**Does the Claude Tag API ever partly apply a change and still return 409? My setup call reported `slack_channel_set_up_settings_conflict`.**

Rarely, and your case is one of the two exceptions. As a rule, a `409` from the Claude Tag API (beta, Claude Enterprise organizations only) means none of the changes you requested were made. The exceptions are:

1. **Channel setup.** A Set Up Slack Channel request might have set the channel up despite the `409`. In that case it returns `slack_channel_set_up_settings_conflict`, the code you saw.
2. **Reply mode on a shared channel.** For a channel shared across workspaces of a Slack Enterprise Grid, a change to the channel's reply mode might have taken effect. Read the channel to find out whether it did.